**Q: Our support bot opens every Claude API call with twenty sample dialogues. Is there a way to stop paying full processing for the same examples each time?**

Prompt caching on Claude Platform was built for that pattern. The API can resume from a specific prefix of your prompt, meaning the opening stretch that stays the same between requests. For repetitive tasks, or prompts with consistent elements, this significantly reduces both processing time and cost.

A prompt packed with examples is one of four cases where caching is especially useful. The other three are prompts carrying large amounts of context or background information, repetitive tasks that reuse consistent instructions, and long multi-turn conversations. In the Messages API, you turn caching on with the `cache_control` field.